Generating JWTs (JSON Web Tokens) for Zoom's Cobrowse SDK is demonstrated in an official Zoom sample called `cobrowsesdk-auth-endpoint-sample`. The partner-built Zoom plugin for Claude, found in Anthropic's `knowledge-work-plugins` repository, lists only one other official sample for this SDK. That one is meant for developers who need a quickstart, and its repository name is `CobrowseSDK-Quickstart`.